An elevator-maintenance company's troubleshooting assistant is ready for field technicians, and its Claude Platform workspace was just pointed at the company's bucket. The developer needs evidence that the storage change is live before opening the tool to the crew.

Setup for Enterprise Frontier Safeguards (EFS, in beta) closes with this check:

1. Send the workspace test requests that contain no sensitive data.
2. Watch the bucket selected under **Sealed Safety Data storage** in the Claude Console for new objects under `slab/` or `safeguards-data/slab/`.
3. After the first new object arrives, wait 10 minutes, then send real traffic.

Until the selection takes effect, Sealed Safety Data (encrypted prompts, responses, and model reasoning) might go to Anthropic-managed storage. If another workspace already sends data to the same bucket, new objects prove nothing about this change, and the developer asks the Anthropic account team before releasing real traffic.